Writing a check for declined Claude API requests raises two practical matters: which fields the check should read, and at what point the decline reaches the application. Anthropic treats the pair together for Claude Platform, describing the fields of a refusal as well as when one arrives. Developers find that description in the reference named "Refusal responses."